**v0 MCP in the Claude marketplace**

v0 is Vercel's AI app builder, and v0 MCP is Vercel's official MCP server for it. An MCP server offers a set of named tools that an AI application can call, and this one connects such an application to v0. In the Claude marketplace the server appears under the short name "v0", with the tagline "Build Full-Stack Web Apps with AI" and an "Add to Claude" link.

The listing describes four things that users can do through the server, all in one place. They can import designs, start and manage chats, send prompts, and get live previews of the apps that are generated.

Eight tools carry out this work, and the listing names them in alphabetical order:

1. `createChat`
2. `getChat`
3. `getPreview`
4. `import-claude-design-from-url`
5. `listChats`
6. `listMessages`
7. `resolveTask`
8. `sendChatMessage`

The names follow two conventions. Seven are written in camel case, with a lowercase verb followed by capitalized words, as in `listMessages` and `resolveTask`. The eighth, `import-claude-design-from-url`, is all lowercase with its words joined by hyphens. Four of the names contain the word "Chat", namely `createChat`, `getChat`, `listChats` and `sendChatMessage`.